A seed catalog company fills order forms in a desktop program. Its developer needs Claude to enter customer notes, press keys several times in a row, and find out where the pointer sits, and he's unsure which of these must report something back.

Only the pointer query does. In a Python driver for Claude's beta computer toolset (a subclass of `BetaAbstractComputerToolset20260801`), the methods look like this, with `self.display` as his own desktop wrapper:

```python
def cursor_position(
    self, context: BetaToolsetCallContext, input: BetaComputerCursorPositionInput
) -> BetaComputerCursorPositionResult:
    x, y = self.display.cursor()
    return BetaComputerCursorPositionResult(x=x, y=y)

def type(
    self, context: BetaToolsetCallContext, input: BetaComputerTypeInput
) -> None:
    self.display.type(input.text)

def key(self, context: BetaToolsetCallContext, input: BetaComputerKeyInput) -> None:
    self.display.press(input.text, input.repeat or 1)
```

`type` enters `input.text`. `key` presses `input.text`, and `input.repeat or 1` falls back to a single press. Both return `None`. Because they are keyboard tools, the constructor requires a `confirm` callable unless `configs` turns them off.